**Q: A colleague told me Claude Code won't work on Windows unless Git for Windows is installed first. True?**

No. On native Windows, Git for Windows is optional for Claude Code, though it is recommended. What it changes is the tool that Claude Code uses to run shell commands. Git for Windows supplies Git Bash, and two Claude Code tools need Git Bash: the Bash tool and the Monitor tool. When Git for Windows is installed, Claude Code uses Git Bash for its Bash tool. When it is absent, Claude Code still runs shell commands, but through the PowerShell tool. Install Git for Windows if you want the Bash tool or the Monitor tool.